A session with no reported errors is not proof that its memory stores are healthy, if the session runs in a self-hosted Claude Managed Agents environment (`config.type: "self_hosted"`). Two kinds of memory trouble never reach the session: a store that couldn't be mounted, and a periodic sync that failed in the background. Both leave their record only in the logs of the worker process, the SDK's `EnvironmentWorker` for Python, TypeScript or Go, so an operator diagnosing memory problems reads those logs.